A computer science student is building a shared whiteboard that runs inside Zoom meetings for his final project. Two settings in his configuration ask for an ID and a secret, and he is unsure whether to make them up or look them up somewhere.

He looks them up. According to the in-meeting apps guide in the partner-built Zoom plugin (anthropics/knowledge-work-plugins on GitHub), the values of both `ZOOM_APP_CLIENT_ID` and `ZOOM_APP_CLIENT_SECRET` come from the Marketplace App Credentials, that is, the credentials for the app on the Zoom Marketplace. The student copies them from there into those two environment variables. This differs from `SESSION_SECRET`, another variable in the same list, which the guide describes as a random string for cookie signing.